`password` and `sslpassword` need quoting in a `key=value` database connection string when another key comes after them. Put the password in single quotes, and escape any quote or backslash in it with a backslash. A self-hosted Claude Managed Agents server upgraded from any release starts only if its strings follow this rule. Here the password `it's` is followed by another key:

```
password='it\'s' host=db.example.com
```